**Where does `AWS_SESSION_TOKEN` go in a cURL call to Bedrock?**

*I have three credential values. I tried cramming the session token into `-u` with the key and secret. Wrong?*

Yes, it belongs in its own header. A cURL request to Claude on Amazon Bedrock's `bedrock-runtime` endpoint is signed with AWS SigV4, and the pieces are split like this:

```bash
--aws-sigv4 "aws:amz:us-west-2:bedrock" \
-u "$AWS_ACCESS_KEY_ID:$AWS_SECRET_ACCESS_KEY" \
-H "x-amz-security-token: $AWS_SESSION_TOKEN" \
-H "content-type: application/json" \
```

`-u` carries only the key pair, written as access key ID, colon, secret access key. The `x-amz-security-token` header carries the session token. `--aws-sigv4` turns on signing for the `bedrock` service in `us-west-2`, and `content-type: application/json` describes the body. These flags are identical for `global.` and `us.` model IDs sent to `us-west-2`.